Choosing between the advisor and orchestrator strategies on the Claude Platform comes down to the shape of the work. An advisor, a frontier model consulted on demand by a smaller model that runs the loop, fits serial work that is hard only in spots. A coding agent with many turns between a few real decisions is the typical case. An orchestrator, a frontier model that delegates bulk work, fits work that fans out across genuinely independent files, documents, or cases, especially more than one context window of it.